**Q: Planning a rotation drill: we disable a Claude Developer API key, watch what breaks, then turn it back on. Any catch?**

One. Disable on the Claude Console's API keys page (`platform.claude.com/keys/api-keys`) is reversible, and **Re-enable** brings the key back. Re-enabling isn't possible, however, while the **Allow creating new API keys** setting is turned off. Organization admins control that setting on the Console's Security page, so check it before the drill starts, or the key may stay off longer than you planned.

You can follow the drill through the Admin API, which reports each key's `status`. The value is `"inactive"` while the key is disabled and `"active"` after it has been re-enabled. Take care to click Disable and not Delete, because deletion is permanent.